**Q: Is there a way to put up a LinkedIn job listing straight from Claude?**

Yes. LinkedIn Hiring Pro is a plugin listed in the Claude marketplace for that purpose. Its listing describes it as a way to "Draft, review, and post one free LinkedIn job from Claude." Two conditions apply. The plugin is meant for eligible LinkedIn members, and its scope is a single free job. Within those limits, it covers three stages: Claude writes a draft of the job, you review it, and then the job is posted to LinkedIn once you approve it. The plugin's marketplace page has an "Add to Claude" button for adding it.